**Run, fix, rerun sounds trivial. Why would it fail?**

*Honestly, eval hill-climbing on a Claude-powered app looks like a while-loop. What separates a useful run from a wasted one?*

The loop in `/claude-api hillclimb` really is simple, and the outcome depends on how disciplined you are inside it. Four habits decide whether it works:

1. Read the actual transcripts instead of pattern-matching on summary stats.
2. Know which change produced which effect.
3. Keep a clean record of what was tried.
4. Don't tune on the same cases that you score on.

The fourth ties into how the result is reported. Improvement on the cases you read while iterating is only the process, and the number that matters is the test-set delta versus the starting point.